A developer at a property management firm has two memory stores, one for maintenance requests and one for leasing, plus three batches of past sessions. Her first idea is a single request that lists both stores and each batch separately, to get everything reorganized at once.

In the Claude API, Create a Dream (`POST /v1/dreams`) starts a dream, an asynchronous job that reorganizes a memory store using session transcripts. Its `inputs` array must hold exactly one `memory_store` entry and exactly one `sessions` entry. She therefore needs one dream per store, with the relevant session IDs gathered into a single `session_ids` list of 1 to 100 IDs:

```json
"inputs": [
  {"type": "memory_store", "memory_store_id": "memstore_..."},
  {"type": "sessions", "session_ids": ["sesn_..."]}
]
```

The endpoint is in beta and needs `dreaming-2026-04-21` in the `anthropic-beta` header. The Dreams API is in research preview.